After opting his architecture studio into the merged Chat and Cowork view, Tomás opened Claude Desktop's Setup window and could not find the switches that allowed each surface separately. Editing those settings in his third-party deployment's configuration changed nothing either.

This was the behavior of `desktopHome`, the key for Unified Claude (beta), added for third-party deployments in v2.31226.0 (2026-10-08). While it was set, `chatTabEnabled`, `chatAdvancedFileAnalysisEnabled` and `coworkTabEnabled` had no effect.

The Setup window reflected that. Its Allowed surfaces section gained two switches for the key: "Opt into the new Chat and Cowork unified view" and "Chat and Cowork unified view". While the key was set, Allow Chat, Allow Cowork and Advanced file analysis were hidden, but their values were kept, so Tomás had lost nothing. A single "Chat and Cowork unified retention period" then set both retention periods.